Two weeks after shipping a redesigned checkout, a product manager named Wei has three chores waiting. He must report how customers reacted, explain why some accounts left, and back up next quarter's priorities with evidence.

Each chore matches a use that Enterpret names on its Claude marketplace listing. For the checkout, the listing includes measuring feedback after a product launch and tracking sentiment trends. For the lost accounts, it includes uncovering churn reasons and NPS drivers. For planning, it covers finding top complaints and feature requests, and pulling customer evidence for PRDs and roadmap prioritization. Wei connects Enterpret to Claude and asks about each topic in turn, drawing on the customer feedback that Enterpret has brought together from his company's channels.